**Lifetime of a system message added mid-conversation**

A `role: "system"` message, which carries an operator instruction into a running Claude API conversation on models that accept system messages, is meant to be sent only when something has changed. After it is sent, it stays where it is until the conversation ends. On Claude models with preserved thinking, where earlier thinking is kept across requests, deleting the message or rewording it makes the thinking after it invalid. A request with invalid thinking fails the prefix check and can get a 400 error.